First-order total is a column that the Claude for Manufacturing supplier-quote-request skill adds to its bid comparison wherever any bid carries tooling. It equals the extended price (unit price × break quantity) plus one-time tooling and is labelled "includes one-time tooling". Its job is to expose a bid that is cheaper per piece and dearer once tooling is counted. The same comparison flags a row whose MOQ, the minimum order quantity, is above the break quantity, since the price does not buy that quantity.